# Troubleshooting: A User Cannot Sign In to Claude Through Microsoft Entra ID SSO

**Symptom:** Single sign-on (SSO) for Claude is configured with Microsoft Entra ID as the identity provider, but a person's login fails.

**Check 1: Compare the email attributes.** This check applies where SCIM provisioning is enabled, which is possible on Enterprise plans and eligible Console organizations. The attribute used for the SCIM email and the attribute used for the SSO email claim must be identical, and a mismatch is the most common cause of login failures. In the Claude application in Entra, open the SAML configuration and look at **Attributes & Claims**. The email claim should send `user.mail`, or whichever attribute SCIM uses. Compare it with the email mapping under **Mappings** in the provisioning settings.

**Check 2: Confirm the assignment.** Open **Users and groups** in the Claude application and see whether the person, or a group they belong to, has been assigned. Someone who is not assigned is neither provisioned nor allowed to sign in to Claude with SSO.

**Check 3: Verify again after any change.** If SCIM is enabled, trigger a provisioning cycle and confirm that people appear in Claude's admin settings. Then have a test user complete an SSO login, and check that they land in your organization's workspace.

**If the problem remains:** Contact Claude's Support team. Include two items in the request: your Entra tenant ID and a screenshot of your SAML configuration.